**Q: What tools does the Summ connector expose for handling transactions and rules?**

The Summ connector, which gives an AI assistant direct access to an account at the crypto tax service Summ, lists these tools on the Claude marketplace for transactions and rules:

```
add_manual_transaction
edit_transaction
bulk_edit_transactions
inspect_transaction
get_transaction_merge_plan
get_filter_options
create_rule
list_summ_rules
```

The first six concern transactions and filtering, while `create_rule` and `list_summ_rules` concern rules. The listing also says you can ask the assistant to search and filter transactions across every connected source, exchange and chain, and to bulk edit transactions with an undo path if a change doesn't land as expected.